# Worked Example: From One Margin to Peer-Group Statistics

The comps-analysis skill in Anthropic's financial-services GitHub repository guides Claude in building spreadsheets that compare peer companies. Its sample template lists three technology companies as of Q4 2024, in USD millions, and those sample figures are used here to show the method.

**Compute the margin.** The skill defines EBITDA Margin as EBITDA divided by revenue. EBITDA is earnings before interest, taxes, depreciation and amortization. In the template, AMZN has EBITDA of 152,600 and revenue of 638,100, which gives 23.9%. Gross Margin and FCF Margin are built on the same revenue denominator, with gross profit or free cash flow as the numerator.

**Enter it properly.** The skill's output checklist requires formulas to reference cells, not hardcoded values. The two dollar figures go in their own cells in blue, the color for inputs. The margin is a black formula cell in this shape:

```excel
=B7/C7                   // Simple ratio (Margin)
```

**Summarize the group.** The template shows EBITDA margins of 78.4% for MSFT, 68.4% for GOOGL and 23.9% for AMZN. Their average is 56.9%, while the median is 68.4%, because one low value pulls the average down. The skill holds that the median and quartiles reveal more about a peer group than the average does.

**Fill the statistics rows.** The checklist asks for at least 5 statistics, namely Max, 75th percentile, Median, 25th percentile and Min:

```excel
=MAX(range)              // Maximum value
=QUARTILE(range, 3)      // 75th percentile
=MEDIAN(range)           // Middle value
=QUARTILE(range, 1)      // 25th percentile
=MIN(range)              // Minimum value
```